**Oops: I launched a Claude Managed Agents session and forgot one of the input files. Must I throw the session away and start over? Java SDK.**

Keep the session. Upload the missing file with `client.beta().files().upload(...)`, then attach it to the open session as a resource through the beta `resources()` calls:

```java
var resource = client.beta().sessions().resources().add(session.id(), ResourceAddParams.builder()
    .betaManagedAgentsFileResourceParams(BetaManagedAgentsFileResourceParams.builder()
        .fileId(file.id())
        .build())
    .build());
```

The session ID goes first. Inside the `ResourceAddParams` wrapper is a `BetaManagedAgentsFileResourceParams`, which you can build with nothing more than `.fileId(file.id())`, the ID from the upload. In the Anthropic Java SDK, `ResourceAddParams` is imported from `com.anthropic.models.beta.sessions.resources`.